**Go SDK: what's the field for choosing header versus body substitution, and does it live under networking?**

In Go and C# it is `InjectionLocation`. Java and PHP spell it `injectionLocation`, and Python and raw JSON use `injection_location`. It does not go inside `networking`: on a Claude Managed Agents (beta) `environment_variable` vault credential it is an optional sibling object with two booleans, `header` and `body` (`Header` and `Body` in Go and C#).

```json
{
  "networking": {"type": "limited", "allowed_hosts": ["api.notion.com"]},
  "injection_location": {"header": true}
}
```

The two settings are independent. `allowed_hosts` determines which hosts the real secret is substituted for, and `injection_location` determines which parts of the request receive it. In the `auth` fragment above, substitution happens only for `api.notion.com` and only in request headers.